A platform engineer maintains three Claude Code plugins in one company marketplace, and all three need the same server definition. To avoid keeping three copies, she stored the file once and had each plugin reach up to it with a `..` path. Now the plugins load without their servers and Claude Code shows `path not read`.

Claude Code won't read an MCP or LSP server file whose path has a `..` part. The supported way to share one server file between plugins in the same marketplace is a symlink: she links the file into each plugin, following Claude Code's marketplace symlink rules. Each plugin's manifest or marketplace entry then names the link with a path that starts with `./` and has no `..`, such as `./servers/x.json`.